**Q: I'm nervous about AI touching my workbook. Doesn't Shortcut start editing cells the moment you give it a request?**

Not according to Anthropic's case study of Fundamental Research Labs, which makes Shortcut. Before executing changes, Shortcut enters planning mode, a stage in which Claude reviews the workbook, identifies issues, and asks clarifying questions. Execution begins once the plan is approved. At that point Shortcut hands the work to a fresh Claude agent instead of continuing with the one that did the planning, which keeps the execution context clean and focused. The order is therefore review and questions first, then approval of the plan, then changes to the spreadsheet.